**Forum thread: "My MCP chart tool works, but Claude never sees the chart" (Microsoft Foundry)**

**Original post.** I call Claude Opus 5.5 through Microsoft Foundry. One of my MCP tools returns a chart as an image. The request succeeds and the response parses normally, yet the answer reads as if no image arrived. My error logs are empty.

**Reply 1.** Check which hosting option your deployment uses. Foundry offers Claude hosted on Azure and hosted on Anthropic, and `claude-opus-5-5` is available in both. When the deployment is hosted on Azure, images coming from MCP tools are swapped for text, and no error is raised. That matches your empty logs.

**Original poster.** It is hosted on Azure. Shouldn't the response body look different, then?

**Reply 2.** Foundry responses follow the standard Claude API response format, `usage` object included, so a body that parses cleanly tells you nothing about whether the image was replaced. What Foundry adds for tracing sits in the HTTP headers.

**Original poster.** A colleague uses Claude Code against this same deployment and configured nothing special.

**Reply 1.** Claude Code recognizes a deployment hosted on Azure and adjusts its own feature set automatically. Your application has to account for the hosting option itself. If the workflow depends on the image, create a deployment hosted on Anthropic and pass its name as `model`.

**Reply 3.** Should something still look wrong after that, record two response headers before contacting support: `request-id` and `apim-request-id`, the second being the Azure API Management identifier. With both values, the teams can locate the request in Anthropic's systems and in Azure's.